**Q: I've done plenty of Zoom integrations but never Video Management. Which granular scopes apply to the videos attached to a channel?**

Videos in a channel have their own `channel_videos` resource. In the granular OAuth scopes reference bundled with the partner-built Zoom plugin's oauth skill (`anthropics/knowledge-work-plugins`), the Zoom Video Management endpoints are:

- List channel videos: `video_mgmt:read:list_channel_videos`
- Add channel videos: `video_mgmt:write:channel_videos`
- Delete channel videos: `video_mgmt:delete:channel_videos`

Each has an `:admin` form as well, such as `video_mgmt:read:list_channel_videos:admin`. The reference places them in the Videos table beside the parallel `playlist_videos` scopes, so check whether your call targets a channel or a playlist before choosing.